**`$ARGUMENTS[0]`, `$0` and `$1` in Claude Code custom commands**

`$ARGUMENTS[0]` is the bracket syntax for indexed arguments that Claude Code 2.1.19 adopted on January 23, 2026, replacing the earlier dotted form `$ARGUMENTS.0`. That release also added the shorthand `$0`, `$1` and so on, which accesses individual arguments in custom commands.

```
$ARGUMENTS.0     indexed syntax before 2.1.19
$ARGUMENTS[0]    indexed syntax from 2.1.19
$0, $1           shorthand added in 2.1.19
```